A sales director wants a short, consistent summary after each bulk push, with a clear view of what went wrong. The contact-actions skill in the Common Room plugin gives Claude this template:

```
## [Action] — Results
**Run:** [runId] · [destination] · [N] contacts
- Succeeded: [N]
- Failed: [N]
- Pending: [N]

| Failure reason | Contacts | Fix |
|---|---|---|
```

The header line carries the run's identifier, the destination and the contact count. Three counts follow for succeeded, failed and pending contacts, then a table pairing each failure reason with the affected contacts and the fix. Claude is told to report only the reasons that the action log, read through `commonroom_list_action_logs`, actually shows. If the director asks for a cause the log doesn't give, Claude does not add one to the table.